**Q: If I cross-post with Windsor.ai for Local Business, one approval of the original draft covers all the platforms, yes?**

No, you approve every version. The `/publish-post` command in the Windsor.ai for Local Business plugin for Claude drafts one post and publishes it to Instagram, Facebook Pages, LinkedIn Pages, Threads, TikTok, YouTube or Google Business Profile. It can also cross-post to several of those destinations. Publishing takes place after the user approves every version, so a post going to Instagram, Threads and Google Business Profile needs your approval for each of those versions before it is published.